**The allowed list in the Claude Code Bash sandbox**

The allowed list names the network hosts that sandboxed shell commands in Claude Code can connect to. A host is a website or server identified by its domain, such as `example.com`. The list starts empty. When a sandboxed command needs a host that is not on the list, your permission mode determines the outcome: you are asked, the command connects, or the connection is blocked.